**The HTTP layer versus application message objects**

The HTTP layer is the preferred place to record Claude API requests when diagnosing preserved thinking, the check that compares the conversation as sent with what each `thinking` block's `signature` recorded on models such as Claude Fable 5.1. An SDK hook works, as does a logging transport or a proxy. The alternative, dumping the application's own message objects, should be avoided where possible: it hides re-serialization, which is exactly the kind of change the check catches.